**How do I make Claude for PowerPoint use my headset mic?**

*I've got a headset and a laptop mic, and I'd rather speak my prompts through the headset. I keep clicking the mic button but that just starts listening. Where's the switch?*

Hover instead of clicking. In Claude for M365, move your pointer over the microphone icon in the chat input, and an arrow appears. Click that arrow to select a different microphone for dictation. A click on the icon itself starts or stops listening, which is why you weren't finding the choice. Dictation is available in the desktop versions of Excel, PowerPoint, Word, and Outlook, and only when your organization uses direct Claude authentication.